One monitor paged a platform team again and again all week without a single action taken, and the team lead asks whether the handoff may carry a wry remark about it. The handoff report template of the `oncall-handoff` skill in the claude-tag-oncall plugin permits a little humor under tight limits. Its writing rule reads: "One dry aside is allowed where the numbers have already earned it". The limit is a single aside, and the figures must justify it first. The template states only this short form and points to step 4 of the skill for the full rule. One place is closed to humor entirely: the guidance for the TL;DR, the two short sentences for a reader with no context, ends with "No jokes here." The noisy monitor still gets a proposal in the alerts table's verdict column.